The "run in background" button in Kwame's build console sometimes does nothing visible, and on one server it throws an error. He needs to tell these outcomes apart. The button calls `backgroundTasks(toolUseId?)`, the `Query` method in the TypeScript Agent SDK (v0.2.139 or later) that moves running Bash commands and subagents to the background.

Where background tasks are enabled, the promise resolves to a boolean. It is `true` when a task was backgrounded or when `toolUseId` was omitted, and `false` when the given `toolUseId` matched no foreground task. Where they are disabled for the session, such as with `CLAUDE_CODE_DISABLE_BACKGROUND_TASKS`, the promise rejects and nothing is backgrounded.

```typescript
try {
  const moved = await q.backgroundTasks(toolUseId);
  if (!moved) console.log("No matching foreground task");
} catch (err) {
  console.log("Nothing was backgrounded", err);
}
```

A `true` from a call without an ID doesn't prove that any task was running.